"Usage is huge, so we're done," says a vice president at a consulting firm after glancing at the Claude Enterprise dashboard. A colleague looks at one quiet department and concludes that its people rejected the tool. Both are treating a number as proof, while Claude Enterprise adoption numbers work as diagnostics. A high count can be one enthusiastic team. A low count can be a team that was never properly enabled, meaning its members weren't made aware of Claude or trained to use it. A low number tells an admin where to look, not what they will find, and a single dashboard shape usually has more than one possible cause. The firm's admin breaks the high total down by group to see whether it is concentrated, and asks the quiet department's lead what happened before drawing a conclusion.